`environment_id` is one of two required values for a Managed Agents session that you start from Terraform outputs. The other is the agent's `id`. Since the Anthropic Terraform provider (`anthropics/anthropic`) doesn't treat sessions as resources, your configuration should output both so that they are available when you create the session. Further values, namely the agent's `version`, the `vault_ids` and memory stores mounted as `resources`, are optional and can be left out of the request.